**Adding Telegram support to Claude Code**

To add the plugin that connects a Telegram bot to Claude Code, a user needs a Claude Code session already running, because installation happens from within it. Typing `claude` opens the session. The plugin is named `telegram` and comes from the `claude-plugins-official` marketplace, and the two names combine in the install command:

```
/plugin install telegram@claude-plugins-official
```